Models with preserved thinking react to an edited history in a specific way. When a screenshot is removed from a Claude API computer use conversation, every thinking block that comes after it in the history becomes invalid, and a request that still includes those blocks can get a 400 error. On-demand compaction (in beta) is the preferred route. If it can't be used, prune several screenshots at a time and drop the invalid blocks. Claude then continues without that reasoning, which can cost more output tokens.